**Stating whether flagged messages broke a policy**

Did the flagged messages break a policy or not? In the review cases of the Claude platform's beta Compliance API, the answer is recorded as one of two strings. If a policy was violated, the string is `"violation"`. If none was, the string is `"no_violation"`. The type that carries this conclusion on flagged messages is called `BetaComplianceReviewDetermination`.